Confirming that a newly merged `.claude/approvals.yml` with `mode: observe` has taken effect calls for a second GitHub pull request. It should be non-draft and go into the default branch. On it, a check named **Claude Approvals** appears, and its title starts with **(observe mode)**. Claude Approvals is the check that reports who still has to approve a pull request.